**`session.status_idle` with async tools in Claude Managed Agents**

`session.status_idle` is the event a Claude Managed Agents session normally emits, with `stop_reason.type: requires_action`, when a tool call under the `always_ask` permission policy needs approval. The session then pauses until the client sends a `user.tool_confirmation` event. Async tools change this behavior. With them, only the call that asks for confirmation waits, and `session.status_idle` might not come, so a client cannot count on that event to signal a pending approval.